**Q: I'm new to MCP auth. If all I have is a server's address, how does my client figure out where users sign in?**

The server tells it. In the Model Context Protocol (MCP) authorization flow for HTTP-based transports (specification version 2026-07-28), the opening steps are:

1. The client sends an MCP request without a token.
2. The MCP server answers with HTTP 401 Unauthorized and a `WWW-Authenticate` header.
3. The client extracts the `resource_metadata` URL from that header.
4. The client requests the Protected Resource Metadata from the MCP server, which returns it.
5. The client parses the metadata, extracts the authorization server or servers, and determines which one to use.

The authorization server is the party that interacts with the user, if necessary, and issues access tokens.